**The `claims` map and CEL `condition` in Okta federation rules**

The `claims` map and the Common Expression Language (CEL) `condition` let a Workload Identity Federation rule for the Claude API match on custom claims in an Okta token. Those claims are first added to the access token in the **Claims** tab of the Okta authorization server. Either mechanism can then match them, which gives finer-grained scoping than matching on the service app's Client ID.